A batch of product manuals is about to be uploaded to the Files API for a coffee-machine repair assistant. The engineer doing the upload works in more than one workspace and keeps a sticky note on the monitor saying which one he last signed in to. He no longer trusts the note.

The Claude Platform command-line tool, `ant`, can answer the question directly:

```bash
ant auth status
```

Running `ant auth status` confirms the organization and the workspace that `ant` is currently logged in to. It also warns when an environment variable is overriding the login made with `ant auth login`, so he should read the output for that warning as well as for the workspace. The same check is useful before a `curl` call to the Claude API that takes its bearer token from `ant auth print-credentials --access-token`.